New Claude models reach Swift apps built on Apple's Foundation Models framework as new constants, delivered in releases of the beta package Claude for Foundation Models. An installed version can therefore lack a constant for an ID you want. First inspect the `ClaudeModel` type in Xcode, which holds the current list. If the ID is absent, build the value yourself from the ID and an explicit declaration of capabilities, then pass it as `name:` to `ClaudeLanguageModel`:

```swift
let model = ClaudeModel(
  id: "claude-experimental-x",
  capabilities: .init(samplingParams: false, effortLevels: [.low, .high])
)
```